**What should I review before the AI Fluency for students final quiz?**

Hi all! I took my time with Claude Academy's AI Fluency for students course, so the early lessons are a little fuzzy now. Before I open the final quiz, which topics would be worth going over again?

**Answer:** Spend your review time on three areas, because these are what the final quiz of "AI Fluency for students" revisits. The first is the 4D Framework. The second is using AI as a learning partner and in career planning. The third is what it means to be the human in the loop. The quiz covers those topics in 8 questions, and a score of 80% or higher passes, so go back over whichever of the three feels least familiar.